**A brand-new user with no saved memory**

On a fresh store, Claude 4 and later models with memory enabled check the directory before starting a task, and find nothing there. Treat this as a normal listing, not a failure. One model answer is the header "Here're the files and directories up to 2 levels deep in /memories, excluding hidden items and node_modules:" followed by one size-and-path line for the directory. That is how `BetaLocalFilesystemMemoryTool` (Python and TypeScript SDKs) handles the first `view` from the Claude API memory tool.